Code written against a 0.x release of the `anthropic` Python package may need edits when the dependency moves to v1, because that upgrade includes breaking changes. A team maintaining such a Claude API integration can check its code against the published list of those changes. That list is the Anthropic Python SDK's v1 migration guide, found in the GitHub repository `anthropics/anthropic-sdk-python`.